Suppose a script sends a request to archive an MCP tunnel and loses the connection before the response arrives, so it cannot tell whether the archival happened. Sending the same request again does no harm, because a call against a tunnel that is already archived leaves everything as it was and hands back the tunnel. This retry behavior belongs to Archive Tunnel, the deprecated beta Claude Admin API endpoint at `POST /v1/organizations/tunnels/{tunnel_id}/archive`.